**403 when redacting a memory version**

*Claude Models on Google Cloud (Anthropic managed). I can read a memory store's versions fine, but the redact call gives 403. I have the Claude Viewer role. What's missing?*

You lack `memoryStores.update`, the IAM permission that authorizes this route:

```
POST /v1/memory_stores/{memory_store_id}/memory_versions/{memory_version_id}/redact
```

Your reads succeed because `roles/claude.viewer` contains `memoryStores.get`, which covers version history. Redaction is checked against the update permission, the same one used to create, change or delete a memory, and Viewer doesn't have it. Both `roles/claude.user` and `roles/claude.admin` do, so the User role is sufficient. Have it granted on the Google Cloud project, which is where these roles are assigned.